# Floors, ceilings, and zeros in self-hosted Claude Managed Agents settings

Several numeric settings of a self-hosted Claude Managed Agents server have a bound or give `0` a special meaning. Durations are written as a number with a unit, such as `30s` or `5m`, and integers as plain digits.

| Setting | Default | Bound or special value |
| --- | --- | --- |
| `server.shutdown_delay` | `0s` | Maximum `5m` |
| `health.check_interval` | `60s` | Minimum `5s` |
| `store.pool_max_conns` | `24` | Minimum `4` |
| `server.max_connections` | `0` | `0` means no limit |

**The ceiling.** After a stop signal, the server goes on serving for the length of `server.shutdown_delay`, and its readiness probe answers `not_ready` during that time. The probe has a second negative answer: `503`, given while the inference provider rejects the server's credential. That answer depends on `health.upstream_affects_readiness`, which is `true` by default.

**The two floors.** The credential check behind the readiness probe runs once per `health.check_interval`, so it can run no more often than every five seconds. The other floor concerns PostgreSQL. `store.pool_max_conns` caps the database connections that a single server's pool opens, and it applies only with `store.backend: postgres`.

**The zero.** `server.max_connections` counts connections from the other direction: those held open at once on the listening address, `server.addr`. Event streams, worker polls, and health probes all draw on the same allowance. Once the limit is reached, a new connection waits until another one closes or its client gives up. A small number is risky on Kubernetes, because a probe can be the connection left waiting, and the kubelet restarts a pod whose probes wait too long.